# How to audit your Claude Code instruction files

Instruction files in Claude Code drift over time. If two of them end up giving opposite directions, Claude may choose one arbitrarily, which is why CLAUDE.md files, nested CLAUDE.md files in subdirectories, and `.claude/rules/` need a periodic cleanup. The `/doctor prompt-audit` command has Claude find the problems for you.

**1. Check the requirements.** You need Claude Code v2.1.283 or later. The audit runs through the bundled `/claude-api` skill, so it is unavailable while that skill is turned off in `skillOverrides` or with `disableBundledSkills`.

**2. Run the audit in a session.**

```text
/doctor prompt-audit
```

With no argument, it covers your CLAUDE.md, CLAUDE.local.md, and AGENTS.md files. It also covers the rules, skills, commands, subagents, and output styles under `.claude/` and `~/.claude/`.

**3. Narrow it if you want.** Pass a path to examine a single file or directory:

```text
/doctor prompt-audit .claude/skills/deploy
```

**4. Read the report.** Claude looks for problems such as:

- instructions written for older models
- references to files or commands that don't exist
- files that contradict each other

The output is a list of findings, along with proposed edits.

**5. Decide what to apply.** Running the audit leaves your files untouched. Nothing in them changes until you ask Claude to apply the edits, so you can read through the proposals first.